**Does live translation use up my Claude limits?**

*Since live translation is a beta, I figured it's separate from my normal usage. I'm on Pro and want to use it a lot on a trip. Right?*

That assumption is mistaken. Live translation counts toward your regular usage limits, even though it is in beta. The conversations you have on your trip, with Claude showing and speaking translations on a phone you share with the other person, draw on the same limits as the rest of your Claude use.

The feature is available on Pro, Max, and Ultra plans, in Claude for iOS (iPhone only) and Claude for Android, so factor it in when you budget your usage while traveling.